**Anthropic Console** is the sign-in button in the Claude Code extension for VS Code for people with a Claude Console account who pay for API usage. Signing in this way causes Claude Code to create an API key in your Console organization. A related button, **Anthropic Console (no API key)**, may also be on the screen; if you see it, it lets you pay for API usage without an API key being created.